# Worked example: counting a prompt with a system prompt, thinking and a tool on Google Cloud (Google managed)

A developer runs Claude through the Google managed offering on Google Cloud and wants a token count for a full prompt: a user message, a system prompt, a thinking setting and one tool. The Token Count API in the beta Messages API gives that count without creating a Message.

```bash
curl https://aiplatform.googleapis.com/v1/projects/$ANTHROPIC_VERTEX_PROJECT_ID/locations/global/publishers/anthropic/models/count-tokens:rawPredict \
    -H 'Content-Type: application/json' \
    -H "Authorization: Bearer $(gcloud auth application-default print-access-token)" \
    -d '{
          "anthropic_version": "2026-10-21",
          "model": "claude-opus-5-5",
          "messages": [{"content": "Hello, world", "role": "user"}],
          "system": [{"text": "Today'\''s date is 2024-06-01.", "type": "text"}],
          "thinking": {"type": "adaptive"},
          "tools": [
            {
              "input_schema": {
                "type": "object",
                "properties": {
                  "location": {
                    "description": "The city and state, e.g. San Francisco, CA",
                    "type": "string"
                  }
                },
                "required": ["location"]
              },
              "name": "name"
            }
          ]
        }'
```

Six top-level fields make up the body. `messages` holds the conversation turns, each with a `role` and `content`. `system` is an array of text blocks. `thinking` is set to `{"type": "adaptive"}`. Every entry in `tools` has a `name` and an `input_schema` that describes the tool's input. The last two, `anthropic_version` and `model`, say which API version and which Claude model the count is for.

The URL never names Claude Opus 5.5's ID. It ends in `publishers/anthropic/models/count-tokens:rawPredict`, and the body alone selects the model. That ID is written plainly as `claude-opus-5-5`, while the same request on Amazon Bedrock uses `anthropic.claude-opus-5-5`.

Despite the larger body, the request sends just two headers, one for the JSON content type and one for the bearer token.